**Tool calls that come from a script**

When an agent in Claude Managed Agents makes its tool calls from scripts, every one of those calls is still subject to the permission policies. Placing a call inside a script gives it no exemption, and one that requires confirmation stays unstarted until you allow it. This way of calling tools is named async tools. The feature has beta status, and its beta header is `managed-agents-2026-04-01`.